Priya maintains the booking software for a chain of physiotherapy clinics and wants Claude to be able to use it. She doesn't know whether the piece she builds should run in the cloud or on each front-desk computer, or where to begin.

The place to begin is `build-mcp-server`, version 0.1.0, a skill in the mcp-server-dev plugin in Anthropic's claude-plugins-official GitHub repository. It is the entry point for developing servers that use the Model Context Protocol (MCP). The skill questions her about her use case and determines the right deployment model: remote HTTP, MCPB (a local server packaged with its runtime) or local stdio. It then picks a tool-design pattern and hands off to specialized skills. In the same plugin, `build-mcp-app` adds interactive widgets rendered in chat, and `build-mcpb` packages a server that must touch the local machine.